**Limiting a credential to one customer**

Single-tenant products and sandboxes are the cases where a developer may want a credential that works for one customer alone. Claude Platform OAuth, in beta on the Claude API, supports this for Linked billing apps, which customers link their organizations to so the app can bill them. To restrict a credential that way, the developer uses a separate credential for each customer.